**Q: Our group has support, operations and sales people doing the Agent SDK Workshop together. What scenarios can they choose from?**

The workshop, built on the Claude Agent SDK for Python, offers six breakouts, which are use cases where you assemble an agent:

- `00-warmup`: the guided demo's briefing task, assembled the breakout way.
- `chief-of-staff`: board meeting prep, email drafting and exec briefings.
- `customer-support`: ticket triage with responses grounded in a knowledge base (KB).
- `sre-agent`: incident investigation that correlates deploys, metrics and runbooks.
- `account-intelligence`: a pre-renewal account review that surfaces hidden churn risks.
- `freeform`: a blank canvas for your own use case.

Support staff fit `customer-support`, operations staff fit `sre-agent`, and sales staff fit `account-intelligence`. Run one with `./workshop breakout <name>`.